A freelance science writer on the Claude Pro plan asks about a protein, and Claude cannot get through to the public database she expected it to check.

Some Claude Science plugins look things up on public websites, and two switches govern that access. On a Pro, Max, or Ultra plan, Claude usually needs both of these on in **Settings > Capabilities**:

- **Allow plugin-listed web requests**
- **Use the internet while making files**

In some accounts the second switch is named **Allow network egress** instead, so she should look for either label. She opens **Settings > Capabilities** and confirms that both are on, not just one.

If she were on a Team or Enterprise plan, an Owner would control these settings, and the fix would be to ask that Owner.